No permission policy in Claude Managed Agents (beta) removes a tool from an agent. Whether you choose `auto`, `always_ask` or `always_allow`, the policy only governs when a tool that is already enabled gets to run. Even `always_ask`, which holds each call for your approval, leaves the tool on the agent. For complete removal, disable the tool.